`gcroot<T^>` is the C++/CLI type that gives a native class a GC-safe reference to a managed object, so that native code can call back into managed code. It comes from `#include <vcclr.h>`. The Zoom plugin's UI Integration Guide for Zoom Video SDK Windows labels it critical: while native code holds the reference, `gcroot<T^>` keeps the .NET garbage collector from moving or collecting the managed object, and callbacks will crash without it.

```cpp
#include <vcclr.h>  // For gcroot

gcroot<MyLibraryWrapper::ManagedWrapper^> m_managed;  // GC-safe ref
```